Where a package is, what was paid, and how a shipping account is configured are questions that can be answered inside a conversation with Claude, with no need to leave it. That is the claim made in the Claude marketplace listing for the EasyPost plugin, which connects a user's EasyPost account to Claude and describes what it supplies as shipping intelligence.